# Questions and answers on Claude's text watermark

**Why does Claude mark its output?**
Anthropic wants people to have signals about the origin of content, and it has legal obligations to meet. It signed the Code of Practice on Transparency of AI-Generated Content under Article 50(2) of the EU AI Act, both as a generative AI model provider and as a generative AI system provider. An imperceptible watermark embedded in generated text is one of the resulting machine-readable marks.

**Does switching products or clouds remove the watermark?**
No. It is applied by the model itself, so any text from a supported model carries it regardless of the Claude product or surface. Access through AWS, Google Cloud, or Microsoft Foundry is included.

**Which models have support across the board?**
Claude Haiku 5.5; Claude Sonnet 5.5 and 5; Claude Opus 5.5, 5, 4.8, and 4.7; Claude Mythos 5.2, 5.1, and 5; and Claude Fable 5.2, 5.1, and 5. Each supports text watermarks on first-party surfaces, text watermarks in cloud partner output, and Content Credentials (C2PA), the signed provenance metadata attached to files.

**Can anyone test text for the watermark?**
Not at present, because watermark detection is a private preview. Access goes to eligible organizations, for example regulators, law enforcement, media, fact-checkers, independent researchers, educational organizations, and EU civil society groups. It also goes to select enterprises that need to verify marks on their own Claude outputs for EU AI Act obligations.

**How does an organization ask for access?**
It submits the Claude Watermark Detector Access Request Form to register interest. Anthropic plans to open the detection API more broadly over time.